Three contractors are joining a project to rebuild a ferry operator's schedule website, and each has Claude Code installed from an earlier job, at whatever version was current then. The project lead plans for all of them to use Claude Code with Claude in Amazon Bedrock and is wondering whether to pin an older release or tell everyone to reinstall.

Neither is needed. With Claude in Amazon Bedrock, which serves Claude through the Messages API on the `bedrock-mantle` endpoint, the version of Claude Code to use is the latest one. A single command performs the upgrade:

```bash
claude update
```

The lead can put `claude update` at the top of the onboarding checklist, so that each contractor runs it before starting work against Amazon Bedrock.